**Where MCP Inspector placeholders are substituted**

Placeholders such as `{{seq}}` and `{{uuid}}` work in any string value of a call's arguments in the MCP Inspector. That covers `--tool-arg`, `--tool-args-json`, a row of a `--load-args-file`, and the `args` and `uri` of a step in a load scenario. Substitution happens only in a `--load` run. Double-brace text that isn't one of the recognized placeholders is sent exactly as written, which leaves an argument that is itself a template untouched.

```bash
mcp-inspector --cli <server> --method tools/call --tool-name lookup \
  --tool-arg id=user-{{seq}} --load --load-requests 1000
```